**Our Python webhook receiver for Claude Managed Agents is one giant `match` block. I want one handler per resource. What families of event type exist?**

There are eight prefixes on `data.type`: `session`, `vault`, `vault_credential`, `agent`, `deployment`, `deployment_run`, `environment` and `memory_store`. Split on the dot instead of using `startswith`, because `vault` would also catch `vault_credential` and `deployment` would catch `deployment_run`.

```python
event = client.beta.webhooks.unwrap(
    request.get_data(as_text=True),
    headers=dict(request.headers),
)
prefix, action = event.data.type.split(".", 1)
```

The families don't share the same set of actions. Only four have an update event: `session.updated`, `agent.updated`, `deployment.updated` and `environment.updated`. An "updated" branch in the handlers for vaults, vault credentials, deployment runs or memory stores has no supported type to match.